A Java service that summarizes shipping-container tracking updates contains a small router. It keeps two counters, one for Claude API requests marked `"us"` and one for requests marked `"global"`, and it switches values whenever one counter looks full. Rate limit errors continue regardless.

The two counters track a single pool. Claude API rate limits are shared across all values of `inference_geo`, a parameter spelled `inferenceGeo` in Java and PHP and `InferenceGeo` in C# and Go. A request with `inference_geo: "us"` and a request with `inference_geo: "global"` consume the same capacity, so alternating between them adds nothing.

The developer should merge the counters and throttle on the combined total. For more real throughput, caching repeated prompt content helps, because tokens read from the cache do not count toward the default input tokens per minute limit.